Efficiency, expansion and new capabilities are the three groups Anthropic uses for measuring the return on investment (ROI) of Claude in a sales organization. Revenue leaders who need to assess what a Claude rollout returns can find this three-part approach in a guide from September 15, 2026, which Anthropic titled "Building an AI-native revenue organization."